Some folders in an online store's codebase are fragile, and the engineer responsible for them wants his coding assistant to slow down and plan whenever it works there. Anthropic's November 25, 2025 guide to CLAUDE.md, the file that gives Claude Code standing project context, includes an example workflow instruction he can adapt:

```
1) Before modifying code in the following locations: X, Y, Z
	- Consider how it might affect A, B, C
	- Construct an implementation plan
	- Develop a test plan that will validate the following functions...
```

The letters are placeholders. He replaces X, Y and Z with the fragile locations, A, B and C with the parts a change might affect, and completes the last line with the functions the test plan must validate. The instruction asks for all three steps before any modification in those locations.